`agent.thinking` events arrive in a Claude Managed Agents session as a progress signal. An app that listens to the session can react to one by, for example, switching a status label to "Working". What the app can't do is pull Claude's reasoning out of the event, since `agent.thinking` carries no thinking text. A panel meant to display the agent's chain of reasoning has nothing to draw from this event, so its use is limited to indicating progress.